**Making a refused fast mode request retry at standard speed, by language**

A fallback entry needs an explicit null speed, not a missing key, for the Claude SDK's client-side fallback middleware to remove `speed` from its retry on another model. Three languages put the null directly in the entry, while the Go SDK sends it by way of `ExtraFields`.

| SDK | Form |
| --- | --- |
| Go | `ExtraFields: map[string]any{"speed": nil}` |
| Ruby | `{model: model, speed: nil}` |
| TypeScript | `{ model, speed: null }` |
| Python | `{"model": model, "speed": None}` |